`max_tokens` hits are one of seven side-channel metrics, meaning measurements other than output quality, that the runner of an eval for a Claude-powered app can record on every case. This one notes whether the model's response reached the `max_tokens` limit. The remaining six are output length in words or tokens, the count of tool calls, whether the model refused, format adherence (which applies when the output is structured), cost, and latency.